**What `gen_ai.conversation.id` identifies in a session**

On OpenTelemetry spans from Claude Managed Agents, the value of `gen_ai.conversation.id` is the session thread ID. It identifies a thread, not the whole session, which matters when multiagent orchestration gives a session several threads. Grouping on this attribute isolates the spans of a single thread, and ordering that group by start time lets you read the thread as a transcript. The attribute for a whole session is a different one, `anthropic.session.id`.